**Decision guide for Squarespace sellers: does the Claude plugin list a tool for the task?**

The Squarespace plugin for Claude is partly aimed at people who already sell on Squarespace. Its marketplace listing says such sellers can see their latest orders, add and update products, and keep customer contacts up to date within a single Claude conversation. The questions below match common tasks against the plugin's 16 listed tools, which span domains, products, orders and contacts.

**Is the task about orders?** Two tools apply: `squarespace_query_orders` and `squarespace_get_order`. The listing describes seeing the latest orders, and it names no tool for creating or updating one.

**Is the task about customers?** Four tools handle customer contacts. A seller adding someone new would look to `squarespace_create_contact`, and one correcting an existing entry would look to `squarespace_update_contact`. The other two are `squarespace_get_contact` and `squarespace_query_contacts`.

**Is the task about products?** Adding and updating products are both covered, and six of the 16 tool names refer to products.

**Is the task about websites or store pages?** The list includes `account_websites_list` and `squarespace_list_store_pages`, both of which have "list" in their names.

**Is the task about a domain?** Two of the tools concern domains, so the same plugin covers that subject alongside the store work.

Orders and contacts differ in one practical way for a seller. Contacts have create and update tools in the list, while orders have only get and query tools.